**Who runs AI at Notion, and what's the stated goal?**

Simon Last, a co-founder of Notion, leads the company's AI efforts. In Anthropic's case study on Notion, the collaborative AI workspace whose AI features are powered by Claude, he described the aim as removing routine effort so people can spend time on more valuable work. His words were: "We want to automate busy work out of knowledge work and free up humans so they can do more high-value activities."